**Operator service account changes and refresh responses**

The operator service account is the only account that can bill a Linked billing (beta) app's customers. Once it's changed or archived, `auth.claude.com` answers token refreshes as follows:

| Token state | After a change | After an archive |
| --- | --- | --- |
| Working | `unauthorized_client` | `unauthorized_client` |
| Already revoked or expired | `invalid_grant` | `unauthorized_client` or `invalid_grant` |

No working token can be refreshed in either case.